**Q: We run a bunch of Claude Managed Agents, and my manager keeps asking which ones cost the most. What are my options?**

The Claude API's beta Get Cost By Dimension endpoint, `GET /v1/organizations/analytics/cost`, has three filters for Claude Managed Agents, each with a matching breakout:

- `agent_ids[]` selects sessions of specific agents, and `group_by[]=agent_id` gives per-agent values.
- `deployment_ids[]` selects sessions that specific deployments started, and `group_by[]=deployment_id` gives per-deployment values.
- `environment_ids[]` selects sessions that ran in specific environments, and `group_by[]=environment_id` gives per-environment values.

For your manager's question, group by agent:

```
GET /v1/organizations/analytics/cost?starting_at=2026-03-01T00:00:00Z&group_by[]=agent_id
```